Platform support for Claude's code execution tool, the sandbox for Bash commands and file operations, covers four platforms, and its status is stable on each: the Claude API, Claude Platform on AWS, Claude Models on Google Cloud (Anthropic managed) and Microsoft Foundry (hosted on Anthropic). One model has its own, shorter list. For Claude Mythos Preview, code execution is supported on the Claude API and Microsoft Foundry.